**How sharing works for Claude artifacts**

An artifact in Claude, whether it was made in a chat, from a template, or in Claude Code, begins as private to the person who made it. Nothing is shared until that person shares it. Sharing settings can't be changed in Claude for iOS or Claude for Android, so this work happens in Claude on the web or Claude Desktop.

The basic sequence is short. Open the artifact, click "Share," choose who else can open it under **Who has access**, then copy the link and send it. Team and Enterprise plans also let you add people from your organization and pick an access level for each one, and Enterprise plans can add groups.

The choices under **Who has access** depend on the plan. Pro, Max, and Ultra offer two: "Only you" and "Anyone with the link." On those plans, specific people get access through an email invitation, which is in beta.

Team and Enterprise offer three: "Only people invited," "Anyone at [your organization's name]," and "Anyone with the link." The menu shows "Only you" while nobody has been added. "Anyone with the link" can be selected only when the External sharing setting is on or an Owner has allowed that particular artifact. When the option is grayed out, an Owner or Primary Owner is the person to ask.

Two kinds of artifact fall outside this pattern. Legacy artifacts, made in a chat, show "Publish" or "Share & copy link" where other artifacts show "Share." Live artifacts, meaning Claude Cowork artifacts made before August 19, 2026, follow sharing rules of their own.